**Zoom Probe SDK upgrade checklist: caching steps**

The Zoom plugin's upgrade checklist for the Zoom Probe SDK ends with two items on caching. One is to add a cache-busting strategy for JS/WASM (JavaScript and WebAssembly) updates, using asset fingerprinting or versioned URLs; cache busting makes clients fetch updated files in place of cached copies. The other is to confirm CDN (content delivery network) and browser cache invalidation behavior before production rollout. The Zoom plugin is a partner-built Claude plugin in Anthropic's knowledge-work-plugins GitHub repository.